TRAIGA is the Texas entry in the table of US state AI laws in the AI Governance Currency Watch, a reference file in Anthropic's AI Governance plugin (anthropics/claude-for-legal). With status as of May 2026, the file reports that TRAIGA came into force on January 1, 2026. It lists exclusive enforcement by the Texas Attorney General, penalties of $10K–$200K per violation and a 60-day cure period, and it points to the Texas Attorney General's site for verification.